# The `search` Skill in Anthropic's Enterprise-Search Plugin

Anthropic's GitHub repository anthropics/knowledge-work-plugins contains an enterprise-search plugin, designed primarily for Cowork, Anthropic's agentic desktop application, and also usable in Claude Code. Its `search` skill, defined in enterprise-search/skills/search/SKILL.md, is a set of written instructions for Claude. The skill covers every connected MCP source (a tool connected through the user's MCP settings) with one query: Claude is told to break the question apart, search in parallel and synthesize what comes back. The argument hint is `"<query>"`.

The skill's description lists the wording that triggers it: "find that doc about...", "what did we decide on..." and "where was the conversation about...". It also applies whenever a user wants a decision, document or discussion that might be in chat, email, cloud storage or a project tracker.

The workflow begins with six steps:

1. Check available sources.
2. Parse the user's query.
3. Decompose it into sub-queries.
4. Execute the searches in parallel.
5. Rank and deduplicate the results.
6. Present unified results.

Step one happens before any searching. Claude is instructed to look through the available tool list and identify which sources are connected. The skill names common categories with placeholders that stand in for a type of tool: `~~chat`, `~~email`, `~~cloud storage`, `~~project tracker`, `~~CRM` and `~~knowledge base`. Any other MCP-connected service is supported as well.

When no MCP source is connected, the skill supplies a message for the user that begins:

```
To search across your tools, you'll need to connect at least one source.
Check your MCP settings to add ~~chat, ~~email, ~~cloud storage, or other tools.
```